**A tool runner that does not continue after a pause**

If an agent built on the Claude API's beta Python tool runner fails to carry on after a server-side tool pauses a turn, check the SDK version first. Older releases of the `anthropic` package leave such a turn unresumed, while newer ones continue it on their own. The stop reason involved is `pause_turn`, and the first release with built-in resumption in the runner is `anthropic` 1.1.0.